**Q: Odd one here. My Claude Code cloud environment is on Limited, and a session reached a domain that I never listed and that isn't in the default allowlist. Could an org setting explain it?**

It could. Outside the unified HIPAA configuration, Claude Code cloud sessions can reach the domains that your organization allows in the **Everywhere** settings at **Organization settings > Claude Tag**. Those requests go through the agent proxy, on a path that doesn't pass through the session's network allowlist. The environment's **Network access** level therefore doesn't stop them: the domains are reachable at **None**, **Limited**, and **Full**.

Check whether the domain appears in those **Everywhere** settings. If it doesn't, look at the hosts listed on the environment's network secrets, which also bypass the allowlist.